`sandbox_egress_restricted` is one of two endpoint-specific error codes of the Claude API's Delete External Key endpoint, the beta organization call that deletes an external key config. The API returns it with HTTP status 403. Like the endpoint's other specific code, it is the value of `error.details.error_code` in the response body.